Minutes before a meeting, a brand manager at a toy company needs one business figure and does not want to build a report for it. Triple Whale offers MOI Chat for moments like this, MOI being short for Metrics, Optimization, and Intelligence. According to Anthropic's case study, MOI Chat lets users quickly query business metrics in natural language, so he types the question in ordinary words. It is the reactive component of Triple Whale's AI agent system: it responds when someone asks, in contrast with the pre-built agents that brands schedule to run on their own. The case study put its volume at about 3,000 analytics requests per day.